Agent Skills, the modular packages of instructions and resources that extend Claude, have the same availability on three platforms: the Claude API, Claude Platform on AWS and Claude Models on Google Cloud (Anthropic managed). Each of them offers Skills through the Messages API and through Managed Agents. In both APIs the status is Available and all models are supported.